**Mapping the `admin` role in self-hosted Claude Managed Agents**

`admin` should be mapped to exact group names in the issuer entry of a self-hosted Claude Managed Agents server:

```yaml
roles:
  - group: cma-admins
    role: admin
```

An administrator can start a session that uses any user's vault. For that reason, give the role only to groups that you trust with every user's MCP tokens.